**How to build a fourth-quarter 2026 connector report for Cowork**

An organization with Cowork cloud sessions (sessions in Anthropic-managed environments rather than on the user's machine) cannot treat October through December 2026 as one series in the Claude Enterprise Analytics API. Coverage changes twice, and neither change restates earlier dates.

1. **Split call counts at November 9.** In user activity, `connectors_used_count` omits most successful cloud-session calls before November 9, 2026, and rises that day with no change in use. Report October 1 to November 8 separately from November 9 onward. Do this for `cowork_metrics` and for `chat_cowork_unified_metrics.sessions`.

2. **Split distinct connectors at December 14.** `distinct_connectors_used_count`, in those same two objects, skips most cloud-session connector use before December 14, 2026. Expect earlier records in which a user has calls but zero distinct connectors.

3. **Split connector usage at December 14 too.** For each connector, `distinct_user_count` and `unclassified_call_count` leave out most cloud-session use before that date and can then rise. `read_call_count` and `write_call_count` can drop, since some calls move to `unclassified_call_count`.

4. **Delete growth percentages that cross a boundary.** A figure such as "calls in late November versus October" compares totals from different coverage periods.

5. **Label session counts for the whole quarter.** No split date repairs `distinct_session_connector_used_count` in connector usage. It can leave out many cloud sessions on any date, in both `cowork_metrics` and `chat_cowork_unified_metrics.sessions`.

The finished report has two segments for call counts, two segments for the December 14 metrics, and a standing caveat beside session counts.